Claude models accessed via Amazon Bedrock are the foundation of the broader AI platform at the cloud security company Wiz. That is one layer of Wiz's partnership with Anthropic, as Anthropic's customer story describes it, and the use of Claude Code for engineering work is another. The Bedrock-based platform includes two named components, an agentic platform called ASKI and an assistant called Mikaii.